**Q: Our LLM gateway bills teams by an application ID sent in a request header. Do I need a proxy in front of it to tag traffic from the Claude Office add-in?**

No proxy is needed. The manifest that `/claude-for-msft-365-install:manifest` generates (a command of the claude-for-msft-365-install plugin) accepts a key called `inference_headers`. Its value is a JSON object of extra HTTP headers, and the add-in attaches them to every request it sends to the gateway at `gateway_url`:

```bash
inference_headers='{"x-application-id":"app123"}'
```

The key exists for accounting and cost-allocation tags like the one you describe, so that you can do without a header-injecting proxy. It takes effect only when the add-in connects through a gateway. Direct cloud connections ignore it.